Claude Cowork, Anthropic's product for handing tasks to Claude, lets work follow the user from device to device with its mobile and web versions, announced on July 7, 2026. A user can start a task at their desk, check on its progress from their phone, and pick up the finished output anywhere.